**Worked example: tracing a liability cap through amendments**

A contracts manager wants the current wording of the liability cap in an agreement that has been amended twice. The tool is the amendment-history skill in the `commercial-legal` plugin from Anthropic's claude-for-legal repository. The command takes files as arguments:

```
/commercial-legal:amendment-history acme-msa.pdf amendment-1.pdf amendment-2.pdf
```

It also accepts pasted agreement and amendment text, and a `--provision <clause name>` option that traces one clause, as in:

```
/commercial-legal:amendment-history --provision indemnity
```

The manager uploads the three files and asks about the "liability cap". The skill's mappings send "liability" and "liability cap" to the limitation of liability provision. Other words would lead elsewhere: "indemnity" or "indemnification" to the indemnification section, "termination" to term and termination, "data", "privacy" or "DPA" to data protection provisions, "IP" or "intellectual property" to IP ownership and licenses, "price", "fees" or "payment" to payment terms, and "auto-renewal" or "renewal" to renewal mechanics. Had the manager's term matched several provisions, Claude would be expected to list them and ask which one was meant.

The filenames here are numbered, so the skill's guidance is to proceed without asking about order. Suppose the upload also included an addendum whose place in the sequence was less clear, and the order was inferred with no confirmation from the manager. The skill then calls for a note at the top of the output that names the doubtful document:

> "Order inferred from document titles — one item I was less certain about: [specific document]. Confirm if this affects your review."

That confidence note is added only where the order is uncertain.